**Q: Before I run the Tres Finance ERP rule skill, I'd like to know what I'll see if I open transaction_profile.txt. What's the layout?**

A: The tres-erp-rule-suggestions skill in the TRES Finance plugin for Claude Code defines six sections for that optional file: WALLETS, TAGS, ASSET CLASSES (verified), ASSET CLASSES (unverified), FINANCIAL ACTIONS, and WALLET x ASSET CLASS. Every section lists transaction counts, in this format:

```
WALLETS (N unique):
  <platform>:<identifier> (<name>) | X txs

TAGS (N unique):
  TAG_NAME: X txs

ASSET CLASSES (verified):
  Asset Name: X txs

ASSET CLASSES (unverified):
  Asset Name: X txs

FINANCIAL ACTIONS:
  action_type: X

WALLET x ASSET CLASS:
  <wallet> → Asset1 (X), Asset2 (Y)
```

Verified and unverified asset classes get separate lists, and the last section shows each wallet's count per asset class.